**`web_search.permission_policy`**

The `permission_policy` block under `web_search` holds the permission policy for tool execution for an agent's web search tool, as returned by the Anthropic Terraform provider's `anthropic_beta_agents` data source. It has three nested variants: `always_allow`, `always_ask` and `auto`. All three are read-only, and the schema defines no attributes inside any of them.

```
items.tools.agent_toolset_20260401.configs.web_search.permission_policy
  always_allow
  always_ask
  auto
```